**Claude Opus 4.5 on Microsoft Foundry: January or February?**

*A colleague says everyone on Foundry gets until February 22, 2027 for Claude Opus 4.5. Can I plan on that for all our Azure subscriptions?*

Only for some of them. On Microsoft Foundry, the February 22, 2027 retirement date for Claude Opus 4.5 applies to Azure subscriptions that sent requests to the model before January 22, 2027. For any other subscription, the model retires on January 22, 2027, the same day as on the Claude API.

The condition is tied to the Azure subscription. If one of yours has been calling Claude Opus 4.5 and another never does so before January 22, the first has until February 22 and the second has the January date. The recommended replacements are `claude-opus-5-6` or `claude-opus-5-5`.